**The two allowed inference geo values**

Two strings, `"us"` and `"global"`, make up the full list of allowed inference geo values defined in the Claude platform's beta Workspaces API. Anyone looking for the definition that holds this pair will find it among the Workspaces types under the heading Beta Allowed Inference Geo. The identifier of that type is `BetaAllowedInferenceGeo`.